**What a Notion query filter needs to know**

Writing a filter for a Notion API query takes two pieces of information about a property, its name and its type, because filters are keyed by both. A data source (the part of a database that owns a schema and rows) maps each name to `{id, type, <type>: {config}}`. A page uses the same names but maps them to `{id, type, <type>: <value>}`. In both cases, as Anthropic's notion-api skill in claude-tag-plugins explains, the map is the `properties` field.